Getting AI help with an analysis while keeping sensitive data unshared is one skill a life scientist can learn on Claude Academy. Requesting checkable answers that display their code, assumptions and sources is a second, and delegating an entire workflow and then testing how trustworthy the output is makes a third. All three are stated learning outcomes of the beta course AI Fluency for Scientists.